Scientific and biological knowledge, coding ability and agentic workflows were the three areas Huang singled out when explaining a model choice for a biomedical research agent. Huang said that Claude "demonstrated the best performance across our benchmarks," particularly in those areas. The remark, quoted in an Anthropic case study, refers to the team's own benchmarks and followed an extensive evaluation of AI models for Biomni, the Stanford-built agent.